**12.5-minute requests followed by `504` errors**

A recognizable pattern can appear in the logs of the proxy in front of a Claude apps gateway: one or two requests stay open for about 12.5 minutes, a run of `504` errors follows, and developers report Claude Code turns that fail after long thinking. Check the upstream type first, because an upstream with `provider: anthropic` is handled by its own procedure. For any other upstream, the remedy is delivered through a gateway policy that gives developers a higher value for `CLAUDE_STREAM_IDLE_TIMEOUT_MS`.